A real-estate listing tool drafts property blurbs with Claude through the Anthropic Python SDK. Its developer wants a timed record of every request and has started writing a wrapper class around the client to produce one.

The wrapper is unnecessary, because the SDK supports OpenTelemetry tracing. Each traced call yields a span, a record of one operation, and spans come from an object called a tracer provider. Once a provider is registered with `trace.set_tracer_provider(provider)`, a plain `Anthropic()` client is traced with no extra option. The condition is order: registration has to happen before the first call that should be traced.

```python
from anthropic import Anthropic
from opentelemetry import trace
from opentelemetry.sdk.trace import TracerProvider
from opentelemetry.sdk.trace.export import ConsoleSpanExporter, SimpleSpanProcessor

provider = TracerProvider()
provider.add_span_processor(SimpleSpanProcessor(ConsoleSpanExporter()))
trace.set_tracer_provider(provider)  # before the first traced call

client = Anthropic()
message = client.messages.create(
    model="claude-opus-5-6",
    max_tokens=1024,
    messages=[{"role": "user", "content": "Draft a blurb for a two-bedroom loft"}],
)
```